**Partially synchronized controls in the Zoom Cobrowse SDK**

The Zoom Cobrowse SDK synchronizes three kinds of form control only in part: drop-down boxes, date pickers and color pickers. For each of them, only the selected result is synchronized between the customer's browser and the agent's view. The `zoom-cobrowse-sdk` skill in the partner-built Zoom plugin (anthropics/knowledge-work-plugins) lists this behavior among the SDK's known synchronization limits.